An accounting software company is preparing a Google Kubernetes Engine (GKE) cluster for agents that reconcile spreadsheets. The engineer wants the setup order right before a fresh install.

For a new install of the latest self-hosted Claude Managed Agents release, the Agent Sandbox add-on, which supplies the Agent Sandbox controller on GKE, is set up in three steps. First, he upgrades the cluster to 1.36.3-gke.1767000 or later if he can. Next, he turns on the add-on:

```bash
gcloud beta container clusters update <cluster> --enable-agent-sandbox
```

If the add-on was already on, he checks whether a migration is needed, even with no sandboxes. Finally, if the cluster remains on an earlier version, he holds automatic upgrades, installs, and migrates the sandboxes before the hold ends. The hold matters because earlier versions use the add-on's `v1alpha1` API, and an automatic upgrade can break sandboxes.